**Review comments on a Maven project that calls Claude through Amazon Bedrock**

The change under review adds a Java job that sends prompts to Claude Opus 4.6 on the `bedrock-runtime` endpoint. Its `pom.xml` declares only `anthropic-java-bedrock`, with no upper version limit.

**Comment 1: dependencies.** Two artifacts are required, and both belong on major version 2, the last one before API version `2026-10-21`. Claude models numbered 4.6 or lower don't support that API version on Bedrock and can answer it with a 400 error.

```xml
<dependency>
    <groupId>com.anthropic</groupId>
    <artifactId>anthropic-java</artifactId>
    <version>[2.0.0,3.0.0)</version>
</dependency>
<dependency>
    <groupId>com.anthropic</groupId>
    <artifactId>anthropic-java-bedrock</artifactId>
    <version>[2.0.0,3.0.0)</version>
</dependency>
```

A Gradle build would write the same limit as `2.+`. If a later change copies Anthropic's example for listing available models, it must add `software.amazon.awssdk:bedrock`.

**Comment 2: client and request.** This part is correct. The Bedrock backend, imported from `com.anthropic.bedrock.backends.BedrockBackend`, is passed to the client builder, and the model is named by its Bedrock ID.

```java
AnthropicClient client = AnthropicOkHttpClient.builder()
    .backend(BedrockBackend.fromEnv())
    .build();

MessageCreateParams params = MessageCreateParams.builder()
    .model("global.anthropic.claude-opus-4-6-v1")
    .maxTokens(1024L)
    .addUserMessage("Summarize this week's build failures.")
    .build();

Message response = client.messages().create(params);
```

**Comment 3: README.** The setup notes skip AWS credentials. They should ask for AWS CLI `2.13.23` or later and explain both ways to get credentials: the AWS configure command, or **Command line or programmatic access** in the AWS dashboard. They should finish with `aws sts get-caller-identity` as the test that the credentials work.